A valid signature doesn't prove that an MCP tunnel artifact for Claude Enterprise belongs to the intended release, since an older signed release passes that check as well. For this reason the version and the digest values that fill the placeholders in upgrade commands shouldn't be copied from the registry. They come from the MCP tunnel releases list, which records versions and digests. No file in the install should change until the release passes verification.